A session, in Claude Managed Agents, is one run of an agent. The agent config (tools, skills, model, system prompt) and the environment config (the sandbox) are reusable definitions, while the session is the individual execution. Anthropic provisions a sandboxed container per session for the agent's tools, unless the environment is `self_hosted`. Running the same agent twice means two sessions.